`Can't restart while work is running or Remote Control is connected` is a Claude Code error about a restart that didn't take place. Claude Code held off on restarting, and the session keeps running as it was before the attempt. The fix is written in the message itself, so read it and follow what it says.